**Guidance for putting Zoom Virtual Agent in an iOS app**

A developer who embeds Zoom Virtual Agent in an iOS app through WKWebView may need to inject scripts from Swift or Objective-C, set up message handlers, relay `support_handoff`, and decide on URL routing policies. These four tasks are the stated purpose of one skill in the partner-built Zoom plugin for Claude. That skill is named `virtual-agent/ios`, and it is published in Anthropic's knowledge-work-plugins repository on GitHub at this path:

```
partner-built/zoom-plugin/skills/virtual-agent/ios/SKILL.md
```